**Q: My coworker shares a server with me but has a separate account, and she can't open files that Claude wrote during my SSH session from Claude Desktop. She could before. What's different?**

Look at the umask of your login shell on that server. A umask is the setting that limits the default permissions of newly created files. Claude Desktop v6.28899.2 (2026-11-19) changed files that Claude creates over SSH or WSL in Code sessions to follow a stricter login-shell umask, and the release warned that other accounts may be unable to read them. Your coworker's separate account fits that case. The same change applied to files that Claude creates in WSL sessions.